**Heard that Claude Sonnet models lose a lot outside Western European languages. Does the data for Sonnet 5.6 back that up?**

Mostly not. On zero-shot Global-MMLU, a benchmark extending MMLU to many languages, Claude Sonnet 5.6 lands between 98.0% and 99.2% of its own English score in 12 of the 14 listed non-English languages. Spanish tops that band at 99.2% and Bengali marks the bottom at 98.0%. Simplified Chinese (98.9%), Hindi (98.8%) and Arabic (98.7%) sit inside it.

Two languages fall below the band: Swahili at 97.7% and Yoruba at 95.0%. These figures compare languages within Sonnet 5.6 only and say nothing about how it ranks against other models. Differences smaller than about 1 percentage point are within measurement noise.